Connecting Claude Desktop to Bedrock with AWS SSO is configured with four string values: a start URL, a region, an account ID and a role name. Support for them shipped in v1.6259.0, dated 2026-05-05. A JSON configuration, whether a local file or bootstrap remote, writes them under `inference.credential` as `ssoStartUrl`, `ssoRegion`, `ssoAccountId` and `ssoRoleName`. In a plist or the registry, the matching MDM keys are, in the same order, `inferenceBedrockSsoStartUrl`, `inferenceBedrockSsoRegion`, `inferenceBedrockSsoAccountId` and `inferenceBedrockSsoRoleName`.